The personal "Export data" button in Claude is not shown to an organization's Primary Owners. This remains true even when "Allow members to export their own data," the setting that lets users export their own chats, is turned on. Primary Owners of Team and Enterprise plans export the whole organization's data instead, using the organization data export.